One API call rarely finishes a desktop task, because each result informs what comes next. In Claude's computer use tool, work therefore proceeds in rounds: Claude asks for actions such as `screenshot` or `left_click`, the application carries them out in its own environment, and the outcomes are sent back so Claude can decide whether more is needed. No user message is required between rounds. This repeating pattern of request, execution and returned results is the center of computer use and is called the agent loop.